Claude Academy's sample prompt for a pipeline review in Claude Cowork reads:

```
Score each open opp in this week's pipeline on stage hygiene, whether there's a real next step, and how long it's sat in stage. Flag the at-risk deals and say why in one line each, then write the manager-ready review doc for our Monday pipeline meeting.
```

Here "opp" is short for opportunity. The prompt is copied into Cowork with a working folder that holds the pipeline export, and it asks for scores, flagged deals and a written review.